A telecom's analytics developer wants to chart how long employees wait before Claude *starts* answering in claude.ai. Her plan is to subtract each question's timestamp from the timestamp of the reply that follows.

That subtraction measures something else. In the response of the Compliance API's Get chat messages endpoint (`GET /v1/compliance/apps/chats/{chat_id}/messages`), `created_at` has a different meaning for each `role`:

- On a `user` message, it marks the moment the message was sent.
- On an `assistant` message, it marks the moment Claude finished generating the message.

If a question shows `08:09:10Z` and its reply `08:09:11Z`, the second value is the end of generation. The gap therefore runs from sending to a completed reply, and the chart should be labeled that way.

Reading these messages requires a Claude Enterprise organization and a Compliance Access Key with the `read:compliance_user_data` scope.